Being told about an access change and losing every part of the old access are different events for a session running in Slack. When an admin's script removes Support tools from the support channel, the sessions running there learn that their access changed, while the plugins and instructions that came with Support tools might stay with them. The action is a Bundle detach, where a Bundle is Claude Tag's named set of access. It is made through the Claude Tag API (beta, Claude Enterprise organizations only).